After updating Claude Code on his Windows workstation in early August 2025, a freelance web developer named Kofi noticed that the history for a client project seemed to be gone. Opening `.claude.json`, he found two entries that both appeared to describe the same project.

This matched a known side effect of version 1.0.68 (August 4, 2025). That release improved Windows permissions checks for allow and deny tools and for project trust, and it came with a warning that the change might create a new project entry in `.claude.json`. The stated remedy was manual and optional: users who wanted their history were to merge the history field themselves.

Kofi's fix was to edit `.claude.json` and merge the history field from the older project entry into the new one. The change was specific to Windows.